**Imaging and physical examinations in the clinical-trial-protocol skill**

For protocol Section 8.2, the clinical-trial-protocol skill in Anthropic's healthcare plugin lists RECIST v1.1, modified RECIST or WHO criteria as imaging assessment criteria, with images stored in PACS in DICOM format. It distinguishes two kinds of physical examination. A complete examination of all body systems takes place at baseline and at the final visit. A directed examination, focused on findings related to the intervention, takes place at interim visits.